**Troubleshooting the Text to SQL pipeline from the Claude Cookbook**

These entries cover the Python code in the Claude Cookbook's Text to SQL guide (published September 23, 2024), which retrieves relevant schema columns from a vector store for Claude's prompt and retries failed SQL with `generate_prompt_with_self_improvement(query, max_attempts=3)`.

**A newly added column never shows up in the prompt.** The schema is embedded only when the store is empty:

```python
vectordb = VectorDB()
if not vectordb.embeddings:
    ...
    vectordb.load_data(schema_data)
```

Once `./data/vector_db.pkl` holds embeddings, they are loaded and reused, and the indexing block is skipped. The stored columns therefore reflect the schema as it stood at the first load, and indexing runs again only if the store starts out empty.

**It is unclear what was read from SQLite.** Run the two extraction statements by hand. `SELECT name FROM sqlite_master WHERE type='table';` lists the tables, and `PRAGMA table_info(employees)` lists the columns of one table. The indexing code takes the column name from `col[1]` and the column type from `col[2]` of each row.

**The function returned `None, None`.** All attempts failed to execute. A successful run returns `sql, result` instead, so test the first value before using the second:

```python
final_sql, result = generate_prompt_with_self_improvement(user_query)
if final_sql:
    display(result)
else:
    print("Failed to generate a valid SQL query.")
```

Three attempts is only the default, and `max_attempts` can be adjusted to suit the use case and performance requirements.

**The output says "SQL executed successfully!" but the answer is wrong.** A retry happens only when execution raises an exception. Any query that runs without error is accepted immediately, so raising `max_attempts` changes nothing in this case. The guide warns that a query might be written correctly yet not give the right answer, and it treats evaluation as a separate step built on Promptfoo, an open source LLM evaluation toolkit.